Budget-minded users of a spreadsheet add-on sometimes get three good sentences about a formula before `claude-opus-5-5` refuses. The developer would like a second model to carry on from those sentences and needs to know how to shape them.

That is the first attempt in fallback credit recovery (Claude API beta, header `fallback-credit-2026-07-01`). The partial response is appended as an assistant message and sent with the refusal's token. Two cleanups happen in Python: blocks of type `tool_use` are filtered out, and trailing whitespace is stripped from the final block when it is text.

```python
def continuation(content: list[BetaContentBlock]) -> BetaMessageParam:
    blocks = [block for block in content if block.type != "tool_use"]
    if blocks and blocks[-1].type == "text":
        blocks[-1] = blocks[-1].model_copy(update={"text": blocks[-1].text.rstrip()})
    return {"role": "assistant", "content": blocks}

retry_messages = [*messages, continuation(response.content)]
```

The attempt is skipped when `fallback_has_prefill_claim` in `stop_details` is `false`. A 400 error moves the code on to the unchanged messages with the token.